"Why add a step?" asks the lead of a small game studio. Her tools programmer wants Claude to write proposed item-stat changes to a separate file, and have a script approve them, before the live balance tables are modified.

The programmer is describing plan-validate-execute, a pattern for Agent Skills (folders of instructions and scripts that Claude uses in a code execution environment). Four reasons support it:

* **Early detection:** validation exposes problems before a single change is applied.
* **Machine verification:** a script delivers an objective check of the plan.
* **Reversible planning:** Claude can revise the plan repeatedly while the original tables stay as they were.
* **Clear debugging:** error messages identify the specific problem.

To set it up, the studio's `SKILL.md` instructs Claude to analyze the tables, create a structured plan file, run the validator on it, execute the plan, and verify the result.